# Support note for Team and Enterprise admins: "I can't find Cowork"

Claude Cowork lets a member describe an outcome and have Claude work through the steps. On accounts with the legacy layout, members start a session by selecting **Cowork** in the message box, beside **Chat**. When a member reports that these options are gone, causes include a combined Chat and Cowork experience on the account, an incognito chat, Cowork being turned off for the organization, and Cowork in the cloud being off for that person. The last two concern organization settings.

**Cowork is off for the whole organization.** Ask the member to open **Settings > Cowork** in Claude Desktop. If it reads "Cowork isn't enabled for your organization", that is the cause. The member's remedy is to ask an admin to turn Cowork on, so the ticket belongs with you.

**Cowork in the cloud is off for the member.** Suspect this when the report comes from a browser or a phone. On Team and Enterprise plans, Cowork on the web and mobile works only with the **Cowork in the cloud** setting on. On Enterprise plans it starts out off by default, so a missing option there can simply reflect the default.

**Questions to ask on intake**

1. Is the member using Claude Desktop, the web, or mobile?
2. What does **Settings > Cowork** in Claude Desktop show?
3. Is incognito on?
4. Has the account moved to combined Chat and Cowork?